**Queuing retries against a 5-minute clock**

A job queue that delays the retry of a refused Claude API request has 5 minutes, counted from the refusal, before the credit is lost. Until then the credit can be redeemed any number of times, unless it came from a message thread, which allows a single use. Only the organization and workspace that received the refusal can redeem it. Running out of time or uses gives a 400 error or the reason `expired`; leaving the scope gives a 400 error, `wrong_organization` or `wrong_workspace`. These limits belong to the fallback credit token (beta).